When Code Review in Claude Code finishes reviewing a pull request and posts no findings, the **Claude Code Review** check run is titled **Code review found no issues**. The title describes what was posted. If this pull request already had an earlier review, the review may have left some findings out, and the body of the review is where a count of those omitted findings can appear.